Entries in `usage.iterations` are where a Claude API response records three kinds of extra model calls: compaction summaries, advisor calls, and attempts made before a server-side fallback. Neither `usage.output_tokens` nor `usage.output_tokens_details.thinking_tokens` (the share of output spent on thinking) includes them. The entries also lack a thinking count, so they do not show how much of such a call went to reasoning.